A ceramicist who sells at markets and online has never linked any accounting software to Claude. All she has is a spreadsheet export of her sales, and she assumes that any report made from it will be a cut-down version.

According to the reference of the report-builder skill in Anthropic's Small Business plugin, that isn't the case. A report built without connectors, the links to tools such as QuickBooks or HubSpot, produces exactly the same shape of spec. The spec is the saved definition of the report, with its cadence, period, comparison, grouping and metrics. What changes is the origin that gets named, as in these lines from the skill's sample:

```
Units         =  sum of quantity by SKU           [uploaded sales CSV]

Sources:      uploaded file — monthly sales export
```

Nothing about the report is degraded except where the data itself is missing from her file.